The Mastercard Developers plugin for Claude provides authentication guides for three subjects: OAuth 1.0a, OAuth 2.0 and Open Finance. Each has a matching tool in the plugin's Claude marketplace listing. The OAuth 1.0a guide is retrieved with `get-oauth10a-integration-guide`, the OAuth 2.0 guide with `get-oauth20-integration-guide`, and the Open Finance guide with `get-openfinance-integration-guide`.